**So Claude reads all these webpages through the browser tool, and I keep wondering: does Anthropic hang on to a separate copy of that page content somewhere?**

Anthropic keeps page content only to the extent of standard API handling. The browser use tool is client-side: your application runs each call, such as `navigate` or `read_page`, against its own browser automation, and Anthropic does not run browser actions. The browser session, downloads, and uploaded files stay in your environment. What you send back, meaning screenshots, page text, and tab state, becomes part of your API request content and follows the standard retention policy, or your zero data retention (ZDR) arrangement if you have one. The tool is ZDR eligible, with restrictions that apply to Covered Models.